Each `Attachment.kind` value maps to a display style in the hillclimb eval report (claude-api skill, state schema v2):

- `image`, `svg`: rendered inline.
- `html`: shown in a sandboxed scrollable iframe.
- `pdf`: opened by the browser's native viewer in a scrollable embed.
- `json`, `text`, `code`: placed in a `<pre>` element.
- `file` (docx, pptx or anything else) and `url`: offered as a download/open chip.

A Hide/Show toggle accompanies all nine kinds.